A question about the next opening or about open slots in a GoHighLevel calendar can lead to a second step, which is offering those times to a customer. One skill in Appointment Booking for GoHighLevel, a MakeBox plugin listed in the Claude marketplace, does both parts: it locates the available times and writes them up as an offer. The skill is called `find-free-times`.